**How do I control which tools' output my Claude Managed Agents agent can take links from when it fetches web pages?**

Use the web fetch URL source tool filter, `BetaManagedAgentsWebFetchURLSourceToolFilterParams`, in the beta Agents API. It sets which tools' results contribute URLs that may be fetched. The filter accepts the string "all" or "none", or an object whose type is "all", "none", "only" or "except". The strings are shorthand, so "none" means:

```json
{"type": "none"}
```

The "only" and "except" types have no string form and need the object. Responses use the object form, so code that reads the setting back should expect an object even if you sent a string.